**Worked example: an orange-rated gap with no policy owner**

Suppose a lawyer runs `/policy-redraft`, a skill in the regulatory-legal plugin of Anthropic's claude-for-legal repository, on a tracked gap between a policy and a rule. The gap is rated 🟠, the policy has no owner in the `## Policy library` config, and the rule's status cannot be confirmed. The skill's instructions lead Claude to the following results.

1. **Inherited markings stay.** The inputs come from `policy-diff`, which analyzes gaps requirement by requirement, and from `gap-surfacer`, the tracker. Any source tags and `[verify]` flags they attached are carried into the redraft.

2. **The missing owner does not block drafting.** The redraft is produced anyway. The memo's reviewer note states that no owner is set for the policy and suggests assigning one with `/regulatory-legal:cold-start-interview --redo`, which makes the approval path routable.

3. **The rating holds.** Because the upstream gap is 🟠, the Bottom line of the Policy Redraft Memo carries that severity, and a 🔴 gap would be treated the same way. This severity floor exists because a reviewing lawyer cannot see a silent demotion. The skill refers to `## Cross-skill severity floor` in the plugin's CLAUDE.md for the rule.

4. **The closing options are adjusted.** The memo ends with a next-steps decision tree that Claude tailors to the result. Here both adjustments apply: option 2 (get more info) moves up because the rule status is unverified, and option 3 (escalate) gets specific because no owner is set.

5. **The file is named as a draft.** It is saved as `[policy-name]-proposed-redraft-[YYYY-MM-DD].md`, never as `[policy-name].md` or `[policy-name]-v2.md`. The date and the word "proposed-redraft" keep it from being taken for the current version.